**Checklist: closing out an eval with `/claude-api build-eval`**

Use this list once an eval for a Claude-powered application (its inputs, runner and grader) has a baseline score and a verified `report.html`. The running example is a flow named `faq-bot`, and its score is invented for illustration.

**1. Say where everything is.** The handover finishes with a summary that gives the location of each artifact and the baseline score. For `faq-bot`, it lists the paths of the runner, the inputs, the grader and `.claude/hillclimb/faq-bot/`, and it states the baseline of 0.74.

**2. Match the next workflow to the reason for the eval.** This applies when the user came to `build-eval` directly.

| Reason for the eval | Workflow |
|---|---|
| Hill-climbing on it | `/claude-api hillclimb` |
| Cutting spend while quality holds | `/claude-api cost-optimize` |
| Cutting response time while quality holds | `/claude-api latency-optimize` |
| Moving to a newer model, not yet done | `/claude-api migrate` |

**3. Bundle a report builder if the eval must be fully self-contained.** Copy `shared/evals/report/build-report-lite.mjs` from the claude-api skill into the eval directory being committed. The script is dependency-free and 15 KB in size. The full viewer, made up of `build-report.mjs` and `lib/` at roughly 1 MB, is offered only if those files are on disk.

**4. Put the flow and the score in the commit message.** When the user chooses to commit, the message names both:

```bash
git commit -m "faq-bot eval: baseline 0.74"
```